**Troubleshooting: Activities Are Missing from a Compliance API Polling Job**

*Symptom.* A job that polls the Claude Compliance API Activity Feed in time windows (`created_at.gte` to `created_at.lt`) finishes without errors, yet some activities never reach the destination. Work through these causes.

**The upper bound is too close to now.** Activities are queryable within 1 minute of occurring. If `created_at.lt` sits nearer to the present than that, the query can run before an activity is indexed. The next window's `created_at.gte` then moves past it, and no later window can bring it back. The loss is silent and permanent. One minute is the documented indexing lag and should be handled as a firm figure. Security posture activities can need longer than 1 minute to become queryable.

**An activity was indexed after its window closed.** This happens even when windows tile perfectly. Deduplicate on the activity `id`, then add one of two safeguards: extend each new window a few minutes back into the previous one, or schedule a reconciliation pass that queries an older window again.

**The job read only the first page.** When a response shows `has_more: true`, the window might hold further pages. Send `last_id` as `after_id` until `has_more` is `false`, or shrink the window.

**The activity is outside the recorded period.** Recording starts when the Compliance API is first enabled for the organization, with no backfill of earlier activity, and retention lasts 6 years. Finding a few entries from before enablement does not contradict this: for organizations enrolled in Access Transparency, those events are recorded even while the Compliance API is off.